A tool that spends money or changes state shouldn't do its work twice by accident. An application using async tools on the Claude Messages API can guard against this by checking, whenever such a tool is called, whether the job exists already. If it is in progress, the handler returns that job; if it has finished, the handler returns the stored result. The guard is needed because Claude occasionally calls the tool again and leaves unused the late result that reports the first call's outcome. Such repeat calls are rare.